**Case Studies: Five Teams Choose Between the Tool Runner and the Manual Loop**

Every custom-tool agent on the Claude Messages API repeats one cycle: request, tool call, execution, result. The SDK tool runner (beta) automates it from the developer's tool functions until Claude stops calling tools, and it is the recommended default. A manual agentic loop is the same cycle written by hand.

**The weather bot (TypeScript).** It has two lookup tools and no special demands, so the team used the runner.

**The data explorer (Python).** Engineers wanted to see what Claude was about to call and to react to failed queries. They assumed this meant owning the loop. It did not, because each runner iteration yields the assistant message before the tools execute, which gives code a place to intervene. They stayed on the runner.

**The deployment assistant (Java).** An operator has to approve each rollout, and the team wants its own logging around every step. Human-in-the-loop approval, custom logging, and conditional execution are the three needs for which the manual loop is recommended. This agent has two of them, so the team wrote the loop.

**The transcription service (Ruby).** Jobs take a long time, so the design uses async tools: a slow tool call is answered right away with `status: "running"`. The runner does not support async tools, which settled the choice in favor of a manual loop.

**The log indexer (Rust).** Its needs are as simple as the weather bot's, yet it also uses a manual loop. The runner ships in the Python, TypeScript, Java, Go, Ruby, PHP, and C# SDKs, and Rust is not among them.